Dana, a regional sales manager, wants to hand Claude tasks from her phone between client visits, but she can't get it going there. Her message box has separate **Chat** and **Cowork** options, which marks the legacy Claude interface, and in that interface mobile and web use of Claude Cowork depends on the plan. If her company is on an Enterprise plan, an owner has to switch on the setting called **Cowork in the cloud** before she can use Cowork on the web or on mobile, so her next step is asking an owner. If the company is on a Team plan, Cowork on the web and mobile is in beta. These conditions belong to the legacy interface with the two separate options.